**Auditability and observability (MCP Security IG)**

Auditability and observability are in scope for the Security Interest Group of the Model Context Protocol (MCP) community. In this area the group deals with requirements for tamper-evident records of tool calls. Such a record shows what a tool call did and under what authority, and it serves compliance and incident review.